`agent_toolset_20260401` is the tool type listed in the quickstart agent file for self-hosted Claude Managed Agents. That file, `quickstart-agent.md`, equips the agent with the built-in tools and allows it to run them without asking you first. The entry sits under `tools` in the YAML front matter:

```markdown
---
name: Quickstart agent
model: claude-opus-5-6
tools:
  - type: agent_toolset_20260401
---

You are a helpful assistant.
```